A hosted MCP (Model Context Protocol) server, also called a remote MCP server, has the widest reach of the three ways to connect Claude to a system. It works in chat in the Claude app, in Claude Code, and in apps built with the Claude API. The alternatives cover less ground: direct API calls function only inside the app that makes them, and a command line tool (CLI) serves mainly Claude Code.